Game masters using a tabletop campaign builder watch Claude's dungeon description appear on screen as it arrives. When the text freezes midway, they refresh within a minute, so the C# developer wants the backend to give up on a silent response sooner than it does now.

The Anthropic C# SDK has a limit for exactly this case. Once a stream has started, it fails by default after 5 minutes without data. The `StreamIdleTimeout` option changes that idle limit, and it can be set on the `AnthropicClient` or through `WithOptions`:

```csharp
using System;
using Anthropic;

AnthropicClient client = new() { StreamIdleTimeout = TimeSpan.FromMinutes(1) };

await foreach (var message in client.Messages.CreateStreaming(parameters))
{
    Console.WriteLine(message);
}
```

Here `parameters` is the request's `MessageCreateParams`. A developer who wants the opposite behavior, a stream that is never cut off for being quiet, assigns `Timeout.InfiniteTimeSpan`, which means no limit.